Two fields read with square brackets and one read with `.get` show how a Python moderation function treats Claude's graded verdict, held in `assessment` after JSON parsing:

```python
risk_level = assessment["risk_level"]
violated_categories = assessment["categories"]
explanation = assessment.get("explanation")
```

The split mirrors the prompt. It requests a numeric `"risk_level"` and the violated `"categories"`, and it marks `"explanation"` as optional, to be included only if the risk level is greater than 0. It also requires ONLY a JSON object without markdown formatting or code fences. These lines come from `assess_risk_level`, Anthropic's content moderation example for the Claude API.